Autocomplete offers nothing with "billing" or "payment" in its name, and the developer of a Java moving-company quote tool wants to page the finance lead when a payment issue blocks Claude. The Claude API signals this with a 402 `billing_error`, and the Java, PHP, and Ruby SDKs have no dedicated class for that status. The approach is to catch the general class and compare its status:

```java
try {
    // call Claude
} catch (AnthropicServiceException e) {
    if (e.statusCode() == 402) {
        // page the finance lead
    }
}
```

In PHP, catch `APIStatusException` and compare its `status`. In Ruby, rescue `APIStatusError` and compare its `status`. These general classes catch every error response, so any narrower handlers belong above them. To resolve the 402, check the payment details in the Claude Console, or in AWS Marketplace when using Claude Platform on AWS.